**One try block or two for a TypeScript Claude stream?**

*I iterate events for the UI, then read the final message. Tools use `eager_input_streaming`.*

Use one block that covers both. The TypeScript SDK materializes tool input at the `content_block_stop` event. If the unbuffered JSON is unparseable, the error rejects whatever you are awaiting at that moment: the `for await` loop when you iterate events, otherwise `await stream.finalMessage()`.

```ts
try {
  for await (const event of stream) {
    // update the UI
  }
  const message = await stream.finalMessage();
} catch (err) {
  // handle only the JSON parse error; rethrow everything else
}
```

A single guard works whichever of the two rejects. Rethrow typed API errors such as `RateLimitError` and `AuthenticationError`, cap retries, and still validate input that does parse, since malformed JSON often yields a truncated object.